**Q: Our Claude Enterprise org already exports OpenTelemetry events. Will that pick up the agentic work in the new unified Claude experience, and is it the best way to see what happened?**

It will pick up events. In the new unified Claude experience (Chat and Cowork unified, on Enterprise plans), a conversation starts as a chat and moves into a cloud session, an isolated sandbox managed by Anthropic, when a task needs to run code or work with files. If you've set up OpenTelemetry (OTEL) export in Organization settings, that cloud session sends the same events as other cloud sessions. By default those events are metadata only.

Anthropic recommends using the Compliance API, which covers conversations in the unified experience and works with your existing access keys.